**Troubleshooting: the eval runner exits with code 2 in `/claude-api hillclimb`**

**Symptom.** The main session applied this round's change, wrote `vN/change.*` in the round's directory and launched the eval runner. The runner exited with code 2, so there is nothing new to verify or to feed into `report.html` through the report builder.

**Cause.** The eval scaffold's harness-integrity gate fired. The runner computes a hash over itself, any lockfile beside it or in the directory it is run from, and the files named in `_state.json.harness_paths`. Exit code 2 means that hash differs from the one last recorded with `--approve-harness`.

**Where to look.** Compare those files with their approved state. The edit may have been an accident. It may also have come from a proposal by the analyzer, the loop's only subagent, that touched a listed harness file.

**Resolution.** Show the user the diff and wait for their OK. The stop is intended: the next run is held until a person has seen what changed. `--approve-harness` belongs to the user, and an unattended round must never pass it to get moving again.

**What a passing check does not prove.** A run that avoids exit code 2 shows only that the hashed files match. The gate ignores `node_modules/`, interpreter and SDK versions, and files missing from `harness_paths`. It detects changes and is not a second security boundary, so it cannot stop an agent that can already write anywhere the user can. That containment comes from the scope of the session's allowlist entry for the runner command.